**Which platforms offer the `drop_block` recovery**

On Bedrock, Vertex, Claude Platform on AWS and the Claude API, a request rejected with "The block is bound to a different conversation" (a 400 caused by editing history after a thinking block was produced) can be resent with `thinking.block_binding.prefix_mismatch_behavior: "drop_block"`. For Foundry, support hasn't been confirmed; the other recovery is to strip thinking blocks from the request and retry once. The platform list follows from the beta that the field depends on, `thinking-binding-controls-2026-08-01`.